**Q: I assumed updating a Claude Tag Bundle replaces the whole record, so I've been resending every field. If I leave out the description, won't it be wiped?**

It won't. The beta Update Bundle endpoint of the Claude API, `POST /v1/organizations/claude_tag/bundles/{bundle_id}`, performs a partial update of a Bundle, the named set of access that Claude can use in a Slack channel or workspace. The body parameters `display_name`, `description` and `instructions` are all optional, and any field you leave out is unchanged.

Clearing is explicit: send null or an empty string for `description` or `instructions`. This body clears the description and leaves the name and instructions alone:

```json
{"description": null}
```

Sending `{"description": ""}` has the same effect. The name works differently, because `display_name` must not be blank.